**Worked example: one research agent image, run two ways**

Maya has a Python Claude Agent SDK research agent working on her laptop and follows the Claude Cookbook recipe "Hosting your agent" (May 22, 2026) to containerize it.

She builds from `claude_agent_sdk/` and not from `hosting/`, because the Dockerfile copies `research_agent/` and `utils/` into the image as well as `server.py`, `run_once.py` and `entrypoint.sh` from `hosting/`. Before those copies, the build has set `/app` as the working directory and run `pip install --no-cache-dir -r hosting/requirements.txt`; after them, it applies `chmod +x` to `entrypoint.sh`.

The build log surprises her with an npm step in an image based on `python:3.11-slim`. Node.js 20 is installed from NodeSource, followed by `npm install -g @anthropic-ai/claude-code@2.1.140`. The reason is that the Claude Agent SDK drives the Claude Code CLI underneath, so the container must carry it, here at a fixed version.

Her first test is ephemeral mode (Tier 1a), a single prompt with no server. Her API key sits in `hosting/.env`, and the question goes in `PROMPT`:

```bash
docker run --rm --env-file hosting/.env \
  -e PROMPT='What is the Claude Agent SDK, in one paragraph?' \
  research-agent
```

The agent prints its answer and the container exits.

A teammate then asks for follow-up questions, so Maya starts hybrid mode (Tier 1b), the long-lived server, and probes it:

```bash
cd hosting/docker && docker compose up --build -d
curl -s http://localhost:8000/health
```

A reply of `{"status": "ok"}` tells her the server is up on port 8000. That server has no auth, so a gateway has to authenticate her teammate's requests.